"Using Claude Opus 5.5 as your daily driver for knowledge work" is an article that Anthropic published on November 12, 2026. It announced that Claude Opus 5.5 had become the default model in Claude for four subscription plans: Pro, Max, Ultra, and Team. The article also compares Opus 5.5 with Claude Haiku 5.5, Claude Sonnet 5.5, and Claude Fable 5.2, and explains how to get the most from Opus 5.5 for knowledge work.